At an auction-bidding assistant, response time matters, so every request carries `speed: "fast"`, the setting that turns on fast mode. The developer also configured a backup Claude model for declined requests. Ordinary calls work, yet a declined request sometimes fails on the second attempt instead of returning an answer.

The cause lies in how client-side fallback retries. This beta middleware in the Claude SDKs responds to a refusal by sending the original Messages API request to the next model in the list, and `speed: "fast"` travels along with it. If that fallback model doesn't offer fast mode, the retry can fail.

The fix is to remove the `speed: "fast"` setting so that it doesn't reach a model that lacks fast mode. Anthropic's guidance on fallback with fast mode shows how to remove it. Check each model in the fallback list, since any of them can receive the retry.